Eight ad platforms (Google, Meta, TikTok, LinkedIn, Amazon, Microsoft, ChatGPT and Walmart Ads) can be reported on from Claude in one blended cross-channel view. The metrics are spend, clicks, conversions, cost per acquisition (CPA) and return on ad spend (ROAS), and Google Analytics 4, Search Console and Tag Manager are covered too. This coverage belongs to the read-only Claude marketplace plugin Adspirer Marketing Analytics.